An IT administrator writes one launch script for a classroom of student machines, and it runs `claude --restricted`. On most machines Claude Code starts normally. On three older laptops it rejects the flag with an unknown-option error, and she wonders whether she mistyped something.

The spelling is fine, and the likely cause is the installed version. Before v2.1.248, Claude Code had no `--restricted` flag, and those earlier versions reject the flag itself as an unknown option. Her script needs Claude Code v2.1.248 or later on each machine.

Where the flag is accepted, students should know one consequence. Claude Code refuses to create cloud sessions from a restricted session, because they would run outside the restricted process and wouldn't enforce restricted mode.